`JsonField<T>`, the Anthropic Java SDK's field type, enables three things where a plain `T` might have been expected. It allows undocumented Claude API functionality to be used. It lets the API response be validated lazily against the expected shape. And it can represent an absent value differently from a value that is explicitly null.